One billing item recurs when Anthropic explains the prices of its newer Opus and Fable models on the Claude Platform. Going from Claude Opus 5 to Claude Opus 5.5, token prices dropped, and this item dropped furthest. For Claude Fable 5.1, it accounts for the bulk of the saving measured in the upgrade comparison on Anthropic's SWE-bench Pro coding subset. The item is the cache-read price, which is what a request pays for repeated context that prompt caching serves from the cache.